Timing matters when a host page drives Zoom Phone Smart Embed, the Zoom phone interface embedded in an iframe. API calls should wait until the iframe's readiness callback has fired, and none should be made before then. This advice is one of the operational notes in the Smart Embed bridge example that the partner-built Zoom plugin includes in its phone skill, in the anthropics/knowledge-work-plugins repository.